Some teams want their support router to judge a ticket purely by what is being requested, however upset the sender sounds. Unhappy messages might pull Claude (including `claude-haiku-5-5` in a routing script) toward the emotion, so the prompt can rule it out in two parts. The first part tells Claude to "Ignore all customer emotions". The second narrows attention to "analyzing the intent of the customer's request and what information the customer might be asking for". Together they form a sample sentiment direction for Claude ticket routing.